Henrik built an integration for his audio-cataloging tool that runs on the user's own machine. It works for him in Claude Code, but a podcaster writes that nothing shows up when she chats with Claude on her phone.

The difference is between local and remote MCP servers. A Claude plugin can reference both kinds, and more than one of each, but they reach different places:

- A remote server, which the developer hosts, reaches users on every surface.
- A local server runs in Claude Code and in a Cowork session that runs on the user's computer in the desktop app. It does not run in chat.

Henrik's server is local, so chat users can't use it. To reach the podcaster, he hosts a remote MCP server and references its URL in the plugin. This wider reach is why most plugins reference remote servers.